On a team scheduling tool, the page that lets Claude access a user's account has an "Allow" control built as a plain link. Other websites can also embed the page.

Both choices need to change for signing in with Claude (beta). This page is the connector's permission screen, where a person allows an OAuth client such as Claude to access their account, and it needs protection so that the account shown is the one that connects.

The allow button should be a `POST` form. The server's cross-site request forgery (CSRF) protection must cover that form, with a token tied to the session. The screen should also not be displayable in a frame on other sites. The scheduling tool's developer replaces the link with such a form and blocks framing.